`top_k`, `top_p` and `temperature` should be left out of Messages API requests to Claude Opus 5.6. Including any one of these sampling parameters can produce a 400 error, and setting it to its default value does not make it safe. The change affects code that was written for Claude Opus 4.6, Claude Opus 4.5 or Claude Opus 4.1. Whatever behavior the parameters were meant to influence should be described in the prompt instead. This request carries none of the three:

```python
client.messages.create(
    model="claude-opus-5-6",
    max_tokens=1024,
    messages=[{"role": "user", "content": "What is the weather in Paris?"}],
)
```